Two threads of a multiagent Claude Managed Agents session can be stopped for different reasons: one has hit the shared spend cap (`budget_reached`) and one is waiting for a tool confirmation or result. The waiting ask takes priority in what the session reports, and it can be answered normally, since the budget does not block settle events such as `user.custom_tool_result`. The session-level report in this case is `requires_action`.